**`endUserAttribution` in Claude Desktop**

`endUserAttribution`, with a capital U, is the corrected spelling of Claude Desktop's boolean managed configuration key for end-user attribution. Release v1.25927.0 (2026-08-04) renamed it from `enduserAttribution`, the form that had shipped in v1.24012.0 (2026-07-21). After the rename, the previous spelling was still accepted, but using it recorded a configuration warning.